An IT administrator at a brokerage is asked to look over a lease-reading add-on before the agents start using it. He wants the exact names of the tools that it lists for uploading, reading, searching and deleting documents.

The add-on is CREparser Lease Abstraction, a connector in the Claude marketplace that turns an attached lease into a summary of terms called a lease abstract. Its listed tools include these eight:

- lease_prepare_upload
- lease_open_upload
- lease_combine_pdfs
- lease_read_pdf
- lease_read_pages
- lease_search_text
- lease_refresh_pdf_access
- lease_delete

Each of the eight begins with the prefix lease_. Two have "upload" in the name, two have "read", and the remaining four are named for combining PDFs, searching text, refreshing PDF access and deleting. The marketplace listing gives these tools by name only, without parameters or descriptions, so the names are what the administrator can record from it.